**In `/claude-api build-eval`, what's the order of preference for where a reviewer reads the eval inputs?**

First choice is whatever the reviewer already uses to look at prompts and transcripts: an existing viewer, a notebook they like, or a markdown convention. Matching their workflow makes it likely that the inputs for your Claude app actually get read. Without such a habit, the default is a markdown file. The alternative is `report.html` from the workflow's report builder, which fits when the cases are already in the eval's results row shape. An ad-hoc HTML page that you write yourself is not an option, because case text from transcripts, tickets and logs is untrusted.